A freelance translator keeps a simple log of every software agreement she works under, with the date each version began to apply. While tidying the log, she finds a row for Claude with a note reading "terms changed in spring 2024" and no exact date. She wants to fill the gap before archiving that year.

The agreement she is tracking is Anthropic's Consumer Terms of Service, and the date she needs is May 1, 2024. Anthropic updated those terms with changes that took effect on that day. It also published a Claude Help Center article, titled "Consumer Terms of Service Updates," summarizing the changes at a high level. Because that article gave only an overview, Anthropic encouraged users to read the updated Consumer Terms of Service in full. She can enter May 1, 2024 as the effective date and consult the terms themselves for the exact wording.